**Q: First time adding a server in Claude Desktop, and it showed me a "fingerprint" and asked if I trust the key. What is that, and where does my answer go?**

The app met a host key that isn't on record on your device. When Claude Desktop connects an SSH remote session through the OpenSSH client and is able to show a prompt, it displays the key's fingerprint and lets you decide. If you trust it, the app writes the key to your own `known_hosts` file. The question is skipped when your SSH configuration already accepts new keys without asking. Some setups can't prompt at all: the Microsoft Store app with `sshTransport` set to `system-openssh` is one, and there you connect once from a terminal before adding the host.